Despite what its name suggests, `subject_prefix` performs an exact comparison by default. In the `match` block of a Claude Platform Workload Identity Federation rule, it is tested against the JWT `sub` claim, with case respected. Only a trailing `*` turns it into a prefix match, in which `sub` must start with the characters before the asterisk. The value `team-a:` matches nothing but that exact subject, while the version below also matches `team-a:worker`.

```json
"match": { "subject_prefix": "team-a:*" }
```